# Build script versus add-in: who notices a bad `access_policies` value

Two components read the `access_policies` value of the Claude Office add-in, the JSON list of allow and deny statements that governs add-in features. One is the manifest build script in the claude-for-msft-365-install plugin. The other is the add-in. They notice different faults.

**The build script** has two levels of response. Text that isn't valid JSON is rejected outright. Problems inside an individual statement draw a warning, one for each affected statement, and are not rejected. The script warns when a statement has:

- a bad `effect` (the grammar allows `"allow"` and `"deny"`);
- an unknown resource type or identifier type;
- a missing or duplicate operator, since each identifier takes exactly one;
- a `file_path` identifier on an `uploaded_file` resource;
- a label-name rule (`mip_label_name`) with no GUID rule (`mip_label_guid`) beside it.

**The add-in** reports two things: an action slug, or feature name, that it doesn't recognize, and a value that it can't parse. When a statement breaks the grammar, the add-in discards it without saying so.

| Fault | Build script | Add-in |
|---|---|---|
| Value doesn't parse as JSON | rejects it | reports it |
| Statement fails the grammar | warns | drops it silently |

The second row explains why the plugin's access-policies command says to fix all warnings at build time. A malformed statement is caught by that warning and by nothing else. An admin who ships past it ends up with a rule that quietly never takes effect.